Two parts of a genealogy app keep losing their cached context. In one, the main Claude agent hands an archive search to a helper agent that runs for about twelve minutes. In the other, a user with a long saved conversation leaves to dig through a box of photographs before answering.

Both pauses outlast the default 5-minute lifetime of Claude's prompt cache. They match the example workloads for the 1-hour cache: an agentic side-agent that takes longer than 5 minutes, and a long stored chat where the user might not respond within the next 5 minutes. The shared trait is reuse less often than every 5 minutes but more often than hourly.

On the Messages API, the developer adds `ttl` to the `cache_control` definition:

```json
"cache_control": {
  "type": "ephemeral",
  "ttl": "1h"
}
```

The longer duration comes at additional cost, and its writes appear under `ephemeral_1h_input_tokens` in `usage.cache_creation`.